An operations lead at a travel agency, Sofia, needs to add one new add-on to a long-running Claude Tag setup. She worries that an older entry, put there years of staff changes ago, will be refused if she includes it in the new list, and she knows that leaving it out would remove it.

With the Claude API's beta Update Bundle Plugins endpoint (`POST /v1/organizations/claude_tag/bundles/{bundle_id}/plugins`), a Plugin that the Bundle already holds can always be kept. She sends its entry back in `plugin_ids` exactly as it is, next to the new identifier:

```json
{"plugin_ids": ["<entry the Bundle already holds>", "plugin_01JyHfbRkZvD1gW7oTqXc3Ne"]}
```

Only the added Plugin has to start with `plugin_` and be available to the organization. Sending the old entry back is necessary because `plugin_ids` replaces the Bundle's whole list of Plugins.